An ID beginning with `sthr_` identifies a thread, and one beginning with `sesn_` identifies its session, in the sample response for listing Managed Agents session threads on Amazon Bedrock. The object holding them, in `id` and `session_id`, also has a `status` (there `"idle"`), a `parent_thread_id` (there null), the fields `created_at`, `updated_at` and `archived_at`, and the nested objects `agent`, `stats` and `usage`. It is marked `"type": "session_thread"` and is returned by List Session Threads, an endpoint of the Claude API's beta Managed Agents API.